A comics publisher holds a monthly pitch day in one Slack channel, and the editors prefer that Claude sit it out. They don't want to lose the instructions they wrote for it there.

One update through the Claude Tag API, a beta for Claude Enterprise organizations that changes Claude's Slack settings, handles this. The request carries only `enabled`, so the channel's other settings stay as they are. In Python, with the channel's `slch_` ID:

```python
import anthropic

client = anthropic.Anthropic()

channel = client.beta.organization.claude_tag.slack_channels.update(
    "slch_011CZkZmRt4vNq8sHbYw2KdX",
    settings={"enabled": False},
)

print(channel.settings.enabled)
```

In C# and Go the field is named `Enabled`. The response is the channel with the settings that it stores itself. Anything inherited from the workspace or the organization's Slack defaults is missing from it, so a short response doesn't mean those settings were lost.